**Finding the scan result for an unserved version**

A dashboard that reports content scan results for Claude Enterprise plugins can show the wrong thing if it reads only plugin objects. While a version is stored and held for its scan, the plugin's own `content_scan` does not cover it, and the plugin's `updated_at` timestamp might not have moved when it was stored. The dashboard has to fetch the waiting version, which is normally the newest, from the Plugins API's get-a-version endpoint, `GET /v1/organizations/plugins/{plugin_id}/versions/{version}`.